January 12, 2027 is the deadline for asking the account team or Support about vulnerability findings from a project that was never moved. From January 21, 2027, Anthropic will delete the old projects along with their findings and scan history, though it may hold backups and scan session records for longer. Nothing changes for projects that are already in the new experience. Both dates concern the retired earlier version of Claude Security, the beta for Enterprise plans.